Genealogists using a family-history site sometimes flag a badly transcribed parish entry, and the developer wants each flag to point at the single model call behind it. She has seen that the Claude API identifies calls with a `request-id` header, so her code looks for that name and stores blanks. The site is evaluating `claude-sonnet-4-6` with the OpenAI Python SDK.

The name differs on this path. Calls through the OpenAI SDK compatibility layer, meaning an official OpenAI SDK whose base URL is `https://api.anthropic.com/v1/`, carry the Claude API request ID in `x-request-id`, which is fully supported and stands in place of `request-id`.

```python
def claude_request_id(headers):  # headers: the response's header mapping
    return headers["x-request-id"]
```

Saving that value beside each transcription links a flag to its request. The compatibility layer is aimed primarily at testing and comparison, and Anthropic recommends the native Claude API for the best experience.